The operations director at a logistics company has watched earlier AI pilots fade once the outside advisers left, and she wants help that leaves her own staff able to carry on. Caylent's ACE practice, short for Anthropic Consulting and Engineering, is described in Anthropic's case study as working in a way aimed at that problem. ACE sends forward-deployed teams, meaning Caylent staff who embed inside the customer organization itself. Once there, they build two things: the integrations, and the internal capabilities that, in the case study's phrase, "make AI adoption stick." Caylent, a cloud consultancy for Amazon Web Services customers, launched ACE in April 2026, and every stage of an ACE engagement runs on Claude Code.